**Decision guide: what happens when you run `/corporate-legal:closing-checklist`**

The closing-checklist skill belongs to the corporate-legal plugin in Anthropic's claude-for-legal repository. It answers the question of what is blocking an M&A close by keeping a checklist with status, critical path and days to close, and it adds items from diligence findings and schedule builds. Use it when you want to ask "what's left to close", check "checklist status", "add to the checklist", or run a scheduled status pull. Two questions decide how a given run proceeds.

**Did you pass an item ID and a status update?**

- *Yes.* The argument is optional, but when it is present the skill runs Mode 3 and updates that item. For example:

```
/corporate-legal:closing-checklist
CP-002: Acme responded, consent form attached, needs countersignature
```

- *No.* The skill runs Mode 4 and reports the blocking items, the critical path and the days to close.

**Are matter workspaces turned on?** The skill looks at `## Matter workspaces` in the practice-level CLAUDE.md.

- *`Enabled` is `✗`.* This is the default for in-house users. The skill works from practice-level context, and the matter machinery stays out of sight.
- *Enabled, but no matter is active.* The skill asks which matter the work is for and offers two answers: run `/corporate-legal:matter-workspace switch <slug>` or say `practice-level`.
- *Enabled, with an active matter.* The skill loads that matter's `matter.md` for matter-specific context and overrides, and writes outputs to `~/.claude/plugins/config/claude-for-legal/corporate-legal/matters/<matter-slug>/`. Its instructions forbid reading another matter's files unless `Cross-matter context` is `on`.